**Q: I was reading through a model's thinking capabilities in the Anthropic Terraform provider and hit something called `between_tools`. What is that, and what does true or false tell me?**

In the `anthropic_models` data source, `items.capabilities.thinking.types.between_tools` reports whether a model accepts thinking with type 'between_tools'. With that type, thinking is turned off, and any short progress updates the model writes between tool calls come back as thinking blocks.

Its `supported` Boolean is false exactly when a request that sends 'between_tools' gets a 400 from that model. A true value does not promise that every such request succeeds. A request sending 'between_tools' can still be rejected for another reason, such as an effort level the model does not allow with thinking off.